Choosing an Opus model for a new project on the Claude API starts with knowing which release is current. That release is Claude Opus 5.6. The older model behind the ID `claude-opus-4-7` is Claude Opus 4.7, which came out on April 16, 2026 and is classed as legacy. It remains available to call, although anyone depending on it should consider a move to Claude Opus 5.6.